# Code review: a script that archives a tunnel certificate

A teammate submitted this shell command for the Claude API's Tunnels API (research preview). It is meant to archive a tunnel's old certificate.

```bash
curl https://api.anthropic.com/v1/tunnels/$CERTIFICATE_ID/certificates/$TUNNEL_ID/archive \
    -X POST \
    -H 'Content-Length: 0' \
    -H 'anthropic-version: 2026-10-21' \
    -H "Authorization: Bearer $ANTHROPIC_API_KEY"
```

**Comment 1: the path parameters are swapped.** The segment after `/tunnels/` is `tunnel_id`, a string like `tnl_...`. The segment after `/certificates/` is `certificate_id`, a string like `tcrt_...` naming the certificate to archive. The prefixes make it easy to check which value is which.

**Comment 2: the beta header is missing.** The Archive Tunnel Certificate endpoint takes `anthropic-version` and `anthropic-workspace-id` as optional strings and `anthropic-beta` as an array of beta names. The Tunnels API requires `mcp-tunnels-2026-06-22` in `anthropic-beta`, so that header has to be added.

**Comment 3: consider the last certificate.** The API permits archiving a tunnel's final non-archived certificate. If this script runs on a tunnel with only one, that tunnel will reject MCP (Model Context Protocol) traffic until someone adds a new certificate. Confirm that a replacement is attached before running it.

**No change needed:** the empty-body POST with `Content-Length: 0` and the bearer token in `Authorization` are correct.

Revised command:

```bash
curl https://api.anthropic.com/v1/tunnels/$TUNNEL_ID/certificates/$CERTIFICATE_ID/archive \
    -X POST \
    -H 'Content-Length: 0' \
    -H 'anthropic-version: 2026-10-21' \
    -H 'anthropic-beta: mcp-tunnels-2026-06-22' \
    -H "Authorization: Bearer $ANTHROPIC_API_KEY"
```